**How Claude opens, lists, changes and closes browser tabs**

A web task that spans several tabs needs four operations, and the Claude API's browser use tool (`browser_toolset_20260801`) has a member tool for each. To bring an existing tab to the front, Claude calls `switch_tab`; to get rid of one, it calls `close_tab`. Each must be told which tab through a mandatory `tab_id`. Getting a fresh tab, which becomes active immediately, is the job of `new_tab`. Finding out which tabs exist is the job of `list_tabs`. Those last two accept no input at all.